**Security and administrative controls in the Claude Enterprise plan**

When Anthropic announced the Claude Enterprise plan on September 10, 2024, it described a set of security and administrative controls for managing and protecting a company's sensitive data. Four were named, and two of them were still to come on the announcement date.

The first control pairs single sign-on (SSO) with domain capture. Together, these let an organization manage user access securely and centralize its control over provisioning.

The second is role-based access with fine-grained permissioning. Under this control, an organization designates a primary owner for its workspace, which Anthropic presented as a way to enhance security and information management.

The third, audit logs, traces system activities for security and compliance monitoring. Anthropic said on September 10, 2024 that audit logs would be available in the coming weeks.

The fourth is System for Cross-domain Identity Management, abbreviated SCIM, which automates user provisioning and access controls. It carried the same timing as audit logs: Anthropic said SCIM would also arrive in the coming weeks.

These four controls govern who can reach Claude within an organization and how activity there is traced. Alongside them, Anthropic made a separate statement about its own handling of customer material. It said that customers' data is protected and that it does not train Claude on Enterprise customers' conversations and content.